A volunteer who maintains a library's plain HTML site wants a full-page Zoom meeting for author talks. The site has no build tools, so she needs to know which script tags to paste and in what order.

The web quick start in `build-zoom-meeting-sdk-app`, a skill in the Zoom plugin in Anthropic's anthropics/knowledge-work-plugins repository, loads version 3.1.6 of the Zoom Meeting SDK from the CDN. Five vendor scripts come first (react, react-dom, redux, redux-thunk and lodash), followed by the SDK itself:

```html
<script src="https://source.zoom.us/3.1.6/lib/vendor/react.min.js"></script>
<script src="https://source.zoom.us/3.1.6/lib/vendor/react-dom.min.js"></script>
<script src="https://source.zoom.us/3.1.6/lib/vendor/redux.min.js"></script>
<script src="https://source.zoom.us/3.1.6/lib/vendor/redux-thunk.min.js"></script>
<script src="https://source.zoom.us/3.1.6/lib/vendor/lodash.min.js"></script>
<script src="https://source.zoom.us/3.1.6/zoom-meeting-3.1.6.min.js"></script>
```

The CDN build provides the global `ZoomMtg` and the Client View, Zoom's full-page interface, which suits her goal. The embeddable Component View comes from npm instead.